Quartr's listing in the Claude marketplace claims "Best-in-class reliability and timeliness." It also presents Quartr, a financial data plugin, as ideal for three kinds of work: financial research, investment analysis, and building data-driven workflows on institutional-grade public company data. Both the quality claim and the list of uses are Quartr's own description of its product.